**Our team wants to save time by postponing the dull parts of an eval-driven Claude cost search and circling back later. Any harm?**

Yes. The steps have fixed positions, and each position exists because running that step later corrupts or wastes the steps done in between. Work them in order.

Caching health, Step 0, illustrates the point. Its state gates the accuracy of every cost measurement that follows, so comparisons run on a silently broken cache give you figures you can't trust. Step 1, auditing the existing prompt and request configuration, follows the same logic: dated prompt content and legacy request parameters corrupt every later comparison. The model × effort walk is Step 2, and the caching check is repeated after each model or effort decision within it.